**Narrowing what an agent's key is allowed to do**

To reduce what a key permits, change its permissions at the issuing service. A key that can read every customer's orders keeps that permission however the agent deployment is configured, because key permissions lie outside the security settings of Claude Managed Agents, a beta feature. Also beyond the reach of those settings are any self-hosted infrastructure you operate, the MCP servers you run, and the custom tools in your application.